**Q: A day is too long to wait for Claude Desktop to force a restart after I push a Claude apps gateway policy change. Can I speed that up?**

Yes. Set `relaunchEnforcementHours` in the policy's `desktop` block in `gateway.yaml` to shorten the default 24 hours before the restart dialog. With `0`, the dialog appears as soon as Claude Desktop finds the change:

```yaml
managed:
  policies:
    - match: {}
      desktop:
        relaunchEnforcementHours: 0
```

An open Claude Desktop looks for a changed configuration every 10 minutes by default, so finding the change can still take that long. The key requires Claude Code v2.1.260 or later on the gateway server and Claude Desktop 1.40609.0 or later on members' machines.